`read` belongs to the agent toolset of Claude Managed Agents (beta) and is on by default. Skill discovery in mounted GitHub repositories relies on it, so a default agent can load the skills stored in a repository's root `.claude/skills` directory without extra tool setup. Turning `read` off has a side effect on skills: such an agent doesn't load any from a repository mounted through the `github_repository` resource.